**Empty responses in a Claude async tool loop**

An empty response is a Messages API response that has no content blocks. A loop for async tools, which run slow calls in the background, leaves such a response out of `messages` and keeps going. Because nothing was stored, the history still ends with the previous `user` message of tool results, and the next results merge into it. Merging also happens when the loop stops before storing a response, either after an error or after a response that stopped early. In Python, the check looks like this:

```python
def add_response(content: list[ContentBlock]) -> None:
    if content:
        messages.append({"role": "assistant", "content": content})
        last_results.clear()
```

Here `last_results` holds the results sent since the last stored response.